**Why bother enumerating everything my Claude support agent should do before I've written any prompts?**

Because what looks like one chat is really several jobs. Anthropic's customer support agent guide describes support chat as a collection of different tasks wrapped up in a single customer interaction, ranging from question answering to information retrieval to taking action on requests.

Breaking your ideal interaction into every task you want Claude to perform, before you build, ensures that you can prompt Claude for each task and evaluate it on each one. In the guide's car insurance example, one conversation contains greeting the customer, explaining electric vehicle coverage, redirecting off-topic questions and submitting details to a quote generation API.